Activating carrier phone numbers in Zoom Phone comes under an update scope: the partner-built Zoom plugin for Claude lists `phone:update:carrier_number` as the granular OAuth scope for Activate phone numbers. Creation has `phone:write:carrier_number` (Create phone numbers), deletion has `phone:delete:carrier_number` (Delete a phone number) and listing has `phone:read:list_carrier_numbers` (List phone numbers). All four end in `:admin` or `:master`, and together these endpoints make up the plugin reference's Carrier Reseller table.